Priya maintains a billing service and has tried her code review against three old buggy pull requests. She wants to write a new review rule, but with so few cases she can't tell whether a better score would mean anything.

The fix is a larger test set in `/eval-builder`, the Claude Code command that runs `/code-review` on past pull requests to see which known bugs it catches. Before testing a rule in `REVIEW.md`, the file of review rules, Priya should have Claude add more pull requests. The target is at least 20 that introduced a bug and as many healthy ones (no known bug), so that scores are steady enough to compare.

`/eval-builder` is in public beta and needs a Claude subscription and Claude Code v2.1.346 or later. Building the set counts toward usage.